**Can I build the STS issuer URL from my account ID?**

*Templating our Claude federation issuer. Hoping `issuer_url` follows a pattern I can fill in with the 12-digit AWS account number.*

The variable part is a UUID rather than the account number, so look the value up instead. Its form is `https://<uuid>.tokens.sts.global.api.aws`, and every AWS account has a unique one. That URL is what you register as the federation issuer for Claude Workload Identity Federation.

To read it, enable outbound web identity federation first. The **IAM > Account settings** page in the AWS console then displays a **Get Token Issuer URL** field holding the value. For a template, fetch it with `boto3.client('iam').get_outbound_web_identity_federation_info()` in Python and feed the URL in per account.